Paying for a partner's software without filing a new budget request is possible when the money comes out of budget that was already approved. For eligible organizations with an Anthropic commitment, a portion of that commitment can be spent on eligible agents and products offered by participating partners. Anthropic calls this payment route a Claude Marketplace purchase, one of two payment options for the partner products on the "Agents and products" page.